Claude Cowork, in which Claude completes multi-step tasks in a user's chosen files and tools, lets a task be started from a phone. Claude keeps working in the cloud even when the laptop is closed, and the user can check in, redirect or review the result from anywhere. Pro, Max, Ultra and Team plans have this automatically. Enterprise plans can opt in.